Who besides an organization admin can attach a workspace to an OpenTelemetry destination that covers only **Selected** workspaces, or detach it? On Claude Platform on AWS, the IAM policy answers that, since the Console there lacks a Workspace Admin role. Otherwise, a Claude Console user qualifies by holding the organization's developer role along with Workspace Admin in the workspace concerned. That user points the **Workspace** filter at the workspace and opens **More actions** in the destination's row.